`cache_read_tokens` and `cache_creation_tokens` are attributes of the `agent.stream` span, the per-call record of main-conversation model calls that the Claude for M365 add-in sends to a custom OpenTelemetry collector. The first counts tokens served from the prompt cache, and the second counts tokens written to it. The add-in asks for prompt caching on every call, but both values come from the provider's response, so they are omitted when the provider does not return them. A custom collector can be used by Claude Enterprise organizations and by direct-provider deployments on Amazon Bedrock, Google Cloud Vertex AI, Microsoft Foundry, or an LLM gateway.